**Three requests, three turns?**

*My agent on `claude-opus-5-6` made three API requests to answer one stock question, and it reasoned again after every lookup. I've been counting that as three assistant turns. Is there a name for the repeated reasoning?*

Count it as one turn. The Claude API requests in a tool loop that answer a single user question together form one assistant turn. Claude thinking again after each tool result inside that turn is called interleaved thinking.

As an illustration, take the question of whether product MUG-7 sells out before a reorder lands. In the first request, `claude-opus-5-6` asks for the product record. In the second, it reasons that 140 units at 45 a week last about 3 weeks and asks for the supplier record. In the third, it weighs the 4-week lead time and answers.